Two screenshots of the same March spending total, taken weeks apart, show different numbers, and the controller at an architecture firm wants to know which one the developer's tool got wrong. The firm has a usage-based Claude Enterprise plan.

Possibly neither. The cost and usage endpoints of the Claude Enterprise Analytics API typically have data within 4 hours of the underlying usage, although it might take up to 24 hours. Values can also change afterward, and there is no fixed date after which a month's values are final. The tool should therefore avoid marking a month as locked, should request past periods again when current figures matter, and should print the retrieval date next to each total. These cost and usage report endpoints are legacy and remain supported, and new integrations should use the Usage and Cost Analytics API.